**The `error` event in a customer-billed `/v1/messages` stream**

An `error` event is how the Claude API reports a billing failure after a streamed `/v1/messages` reply has begun. This applies to Claude Platform OAuth linked billing (beta), where an app bills requests to a customer's linked Claude organization. The HTTP status is already `200`, so the failure travels in the stream with these values:

```json
{
  "error": {
    "type": "billing_error",
    "details": {
      "error_code": "linked_organization_billing_unavailable"
    }
  }
}
```

The Anthropic SDK's class for a `402`, such as `PaymentRequiredException` in Java and PHP, doesn't catch this event.